A systems administrator volunteering with the Model Context Protocol (MCP) project has inherited mystery servers at past jobs: no owner, settings changed by hand, and nobody willing to switch them off. Asked to set up a new shared resource, she wants to know what counts as finished. The MCP Infrastructure Working Group, which maintains MCP's shared infrastructure, states it as a success criterion. Resources managed by the group have a named owner, recorded configuration, and instructions for maintenance, recovery, and removal. She turns that into a checklist: name the owner, record the configuration so it can be reviewed and reproduced, and write how to maintain the resource, how to recover it, and how to remove it. The criterion applies to resources the Infrastructure Working Group manages; other groups keep responsibility for their own services.